`CLAUDE_CODE_DISABLE_POWERSHELL_CMD_RM_DENY`, which requires Claude Code v2.1.283 or later, is read from the launch environment only and ignored in the `env` key of every settings file. Seven other variables follow that rule: `CLAUDE_CODE_DISABLE_DANGEROUS_RM_TIMEOUT`, `CLAUDE_CODE_DISABLE_SUBSTITUTION_RM_PROMPT`, `CLAUDE_CODE_DISABLE_INLINE_SHELL_RM_PROMPT`, `CLAUDE_CODE_STRICT_INLINE_SHELL_RM_PROMPT`, `CLAUDE_CODE_DISABLE_MOUNTED_DRIVE_RM_PROMPT`, `CLAUDE_CODE_DISABLE_ULTRAREVIEW_TRUST_CHECK`, and `CLAUDE_CODE_DISABLE_UNCHECKED_ACTIONS_ERROR`. The launch environment is the one you start Claude Code from, and "every file" covers user, project, local, and managed settings.